New hires at a landscaping firm keep asking Tomás three things about the quoting routine: why it exists, whether it covers one-off tree removals, and what order things happen in. The standard operating procedure (SOP) template used by `/process-doc`, a command in Anthropic's Operations plugin, has a heading for each question.

```markdown
### Purpose
[Why this process exists and what it accomplishes]

### Scope
[What's included and excluded]

### Process Flow
[ASCII flowchart or step-by-step description]
```

Purpose gives the reason for the process and what it accomplishes. Scope states what is included and what is excluded, so tree removals would be listed on one side or the other. Process Flow shows the sequence, either as an ASCII flowchart, drawn in plain text characters, or as a step-by-step description.